Gustavo, a research assistant, uses a lab's Windows computer and would prefer not to alter its PowerShell settings. His attempt to get Claude Code through npm ends with `running scripts is disabled on this system`. PowerShell's execution policy is blocking the `.ps1` launcher scripts that npm creates, such as `npm.ps1` and `claude.ps1`.

Two routes leave the policy untouched. The first is to call the `.cmd` launchers: typing `npm.cmd` in place of `npm`, and `claude.cmd` in place of `claude`, gets the same work done, and the execution policy doesn't apply to those files.

The second is to drop npm and use Claude Code's PowerShell installer, which puts a binary on the machine and not a `.ps1` script:

```powershell
irm https://claude.ai/install.ps1 | iex
```